`api_key_ids[]` and `workspace_ids[]` filter the `/v1/organizations/usage_report/messages` report, part of Claude Platform's legacy Usage and Cost API for Claude Console organizations, by API key and by workspace. Each parameter is repeated once per ID:

```text
api_key_ids[]=apikey_01Rj2N8SVvo6BePZj99NhmiT&api_key_ids[]=apikey_01ABC123DEF456GHI789JKL&workspace_ids[]=wrkspc_01JwQvzr7rXLA5AGx3HKfFUJ
```

The List API Keys endpoint retrieves the organization's API key IDs. Workspace IDs are available from the List Workspaces endpoint or in the Claude Console.